A site reliability engineer is told to stand up Anthropic's service that brokers company logins and model traffic for Claude Code. He spends part of the morning hunting for a separate server package to download and finds nothing that looks like one.

The server is already in software he knows. Claude apps gateway is included in the `claude` binary, so the same executable that runs Claude Code on a laptop also runs the gateway server. He writes a YAML configuration file and starts the server with:

```bash
claude gateway --config gateway.yaml
```

The `--config` flag points at the file holding the gateway's options. Both the machine running the gateway server and each developer's machine must be on Claude Code v2.1.195 or later, and `claude update` fetches the latest release.